# Architecture Decision Record: Floor Plans in a Renovation Planner

**Status.** Accepted.

**Situation.** Our planner sends floor plans and room photos to a Claude API model with preserved thinking. Users return to the same plan over many turns. A replayed `thinking` block verifies only when the earlier conversation, media included, is unchanged. Our files sit behind signed URLs, and designers sometimes upload new versions.

**Decision 1: long-lived media uses a `file_id` or base64 from the first request.** We rejected starting with a `url` source and converting it later, since moving an earlier block away from `url` is itself an edit.

**Decision 2: URL rotation alone needs no workaround.** The check compares bytes, so a fresh signature on a URL that serves identical content passes. The risk is a URL-sourced block that changed, or bytes that differ from the first fetch, which re-signing and re-upload code can cause. The diagnosis is pattern `image_url_resigned` with kind `media_content_changed`, and the diff script `prefix_diff.py` shows `content[j] (image) changed`.

**Decision 3: photos are downscaled on arrival.** Stored turns are never resized. Removing, shrinking or swapping earlier media for a placeholder is `media_stripped` (`blocks_removed` or `blocks_modified`), shown as `content[j] (image) removed`.

**Decision 4: tool renders travel in the producing tool's `tool_result`.** There, server-side context editing can clear them later, so no client strip is needed. As a remedy for `media_stripped`, a `file_id` is appropriate only for bytes that would drift.

**Accepted cost.** If a cap on user-turn images becomes unavoidable, we will strip deterministically to cap-minus-headroom, and each time the cap is crossed we will count it as an edit.